A tenant's IT administrator has been emailing staff a reminder to point Claude only at their project directories. People forget, and he would like the application to enforce the rule.

Claude for Government has a setting for this. On the Config page, **Allowed workspace folders** restricts which local folders users may attach in Claude Desktop. Once he lists the project directories, the desktop client refuses folders outside the list in three places: in the workspace picker, in requests Claude makes during a session, and in Claude's file tools. Neither a user browsing for a folder nor Claude asking for one mid-task gets past the list.

He should choose the entries knowing what they permit. In Cowork, the mode for longer tasks with a workspace folder, Claude's file tools may both read and write in the listed folders.